**Spencer Fox of ZoomInfo on Anthropic's prompt generator**

Spencer Fox, Principal Data Scientist at ZoomInfo, was quoted in Anthropic's May 20, 2024 announcement of the prompt generator, an Anthropic Console feature in which Claude writes prompt templates. He said: "We built a new RAG application and reached MVP in just a few days, reducing the time it took to refine prompts by 80%." Fox also said the feature highlighted techniques he hadn't been using to boost performance.